Kwame watches the browser's network traffic while debugging a button in the email agent demo (anthropics/claude-agent-sdk-demos repository). The button should move a task to another column, and he needs to know what a correct outgoing message looks like.

In the demo's UI State and Components System, a component triggers a backend action through a client-to-server WebSocket message of type `component_action`:

```typescript
{
  type: 'component_action',
  instanceId: string,
  actionId: string,
  params: Record<string, any>
}
```

`instanceId` identifies the component instance, `actionId` names the action to run, and `params` carries its arguments as an object with string keys. Kwame can compare the frames leaving his browser with this shape and confirm that all three fields accompany the `type`. The direction matters too: messages such as `ui_state_update` travel the other way, from server to client.